**Q: I gave a saved server a bad name in the MCP Inspector. Do I have to delete it and add it again, or is there something like a rename method?**

Deleting isn't necessary. Renaming in the MCP Inspector CLI is an option on the `servers/edit` method: name the existing catalog entry in `--server` and the new name in `--rename`.

```bash
mcp-inspector --cli --method servers/edit --server my-server --rename my-renamed-server
```

The command rewrites the catalog (the Inspector's list of saved servers) without connecting to the server. It fails in two situations. If the Inspector's secret store is in-memory, a `--rename` is refused, since the secrets would be lost when the run exits. It is also refused with `--config`, because only the writable catalog can be changed.